A slider labeled "thinking tokens" sits in the admin panel of a home-renovation estimator, left over from an earlier Claude model. Staff nudge it up and down by guesswork. The estimator is now moving to Claude Opus 4.8, and the developer wonders what number to preset.

That slider reflects extended thinking, the manual `budget_tokens` mode of earlier Claude models. Claude Opus 4.8 uses adaptive thinking: the model itself decides how much to think on a request, whether it is pricing one door or a whole kitchen.

The control that steers adaptive thinking is the effort parameter. For Claude Opus 4.8 on the Claude API, effort defaults to `high`. So the developer removes the token slider and exposes effort as the setting that staff can adjust. If the estimator sends no effort value, its Claude API requests run at `high`.